**I keep credential configs in files and usually feed them to CLIs on standard input. Any reason not to do that with `ant` for a WAG credential?**

Yes. Some `ant` releases silently drop `scope` when `auth` arrives through standard input, leaving you with a credential that lacks the scopes you meant to request. For workload authorization grants (WAG) in Claude Managed Agents, a beta available by request, pass `auth` with the `--auth` flag:

```bash
ant beta:vaults:credentials create \
  --vault-id vlt_011CZkZDLs7fYzm1hXNPeRjv \
  --display-name Tickets \
  --auth '{type: wag, mcp_server_url: "https://mcp.example.com/mcp", scope: "tickets:read"}'
```

Replace the vault ID, server URL and scope with your own. Since `scope` is immutable, a credential created without it has to be replaced.